**Who owns a Claude Tag bundle**

Bundles in Claude Tag, Claude's Slack app, hold credentials and apply in places such as channels. They belong to your Claude organization, not to a Slack workspace. Uninstalling the app from a workspace keeps them, and so does disconnecting the workspace. Only the places where the bundles apply in that workspace go away. Removing a bundle's credentials is a separate action, **Delete bundle**, found in the menu on the bundle's page.